**Coming from other event systems, I expected one "permission" field. Managed Agents gives me `evaluated_permission` and `evaluation`. Aren't they redundant?**

They answer different questions. On a Claude Managed Agents tool-use event, `evaluated_permission` is the result of the permission check (`"allow"`, `"ask"` or `"deny"`). The `evaluation` object explains where that result came from: its `type` names the policy, such as `always_allow`, `always_ask` or `auto`. A paused call shows why both matter. Top-level `"ask"` can come from `{"type": "always_ask"}`, a fixed policy, or from an `auto` evaluation in which the server reached no determination. Only `evaluation.type` separates the two. Most events include the `evaluation` object, but not every one does, so check that it exists before reading it.